The Robin (Workplace) integration connects Claude to Robin, a platform for managing desks, rooms and hybrid office schedules, and it includes lookup features alongside booking. Claude can look up office locations, floors, building hours and closed days. It can also search by name, and that search covers three kinds of things: people, desks and spaces.